**Question from a backend developer:** Claude's adaptive thinking seems to have several knobs. If I only touch one, which? And will it ensure that every reply has reasoning I can log?

**Answer:** Touch effort. With adaptive thinking on the Claude API, Claude determines per request whether to reason and for how long, and effort is the main control over that choice. It shifts two things at once: how often Claude thinks and how deep the thinking goes. Choose among `low`, `medium`, `high`, `xhigh` and `max` before trying anything else.

On logging, the answer is no. A thinking block, the part of the response that carries the reasoning, isn't guaranteed at any level, `max` included. Your logger has to cope with replies that contain none.